Structured data was absent from the OCSF events in NVIDIA OpenShell 0.1.2's log stream, according to the openshell-policy project in the anthropics/claude-quickstarts repository. Every line had an empty `fields` map, although OpenShell documents that map as holding structured key-value fields from the tracing event. The event itself came as shorthand in `message`, such as `NET:OPEN [INFO] ALLOWED /usr/bin/curl(0) -> example.com:443 [policy:r engine:opa]`, inside a `SandboxLogLine` with `level: "OCSF"`. The project saw this on a sandbox with network activity, read through `WatchSandbox` and `GetSandboxLogs`.